**Designing before the plumbing is chosen**

Priya is sketching an internal assistant that links Claude to her hospital supplier's ordering system. Her infrastructure colleague has not yet decided how the components will talk to each other, and she worries that picking an integration approach now will tie the project to one communication channel.

The Model Context Protocol (MCP), which connects Claude to external services and data sources, suits this position. Its communication system is transport-agnostic, meaning that it is not bound to one particular way of carrying messages. MCP clients and MCP servers communicate by exchanging message types.

Priya can therefore plan around the two roles: a server that exposes tools, resources and prompts, and a client that consumes them. The introduction of the Claude Academy course "Introduction to Model Context Protocol" starts with MCP's architecture, and the course covers the message types used between clients and servers.